**Q: What happens when I upload more to a Claude Project than its context can hold?**

As project knowledge approaches the context limit, Claude enables Retrieval Augmented Generation (RAG) mode, which Anthropic says expands capacity by up to 10x. This comes from Anthropic's "Skills explained" guide of March 5, 2026, which gives each Project, a self-contained workspace with its own chat history and knowledge base, a 200K context window. The guide also explains how uploads are shared: everything added to a project's knowledge base becomes available across all chats within that project, and Claude automatically uses that context to give more informed, relevant responses.